**I want to try a riskier approach in Claude Code without losing the conversation I have. Is that `/branch`, `/fork`, or `/subtask`? I keep mixing them up.**

For trying another direction yourself, use `/branch [name]`. It branches the conversation at the current point and switches you into the branch. The original is preserved, and `/resume` takes you back to it.

The other two fit different needs:

- `/fork` runs a copy of the conversation as a separate background session, and you don't switch into it.
- `/subtask` hands a side task to a subagent, which reports back into the conversation that you're in.